# Decision guide: do Managed Agents outcomes fit your platform and data rules?

Outcomes are a beta feature of Claude Managed Agents in which an agent iterates on its work until a grader judges that a rubric is satisfied. The questions below settle whether the feature is open to a given project.

**Which platform does the project use?**
Outcomes are offered on the Claude API, on Claude Platform on AWS, and on Claude Models on Google Cloud (Anthropic managed). All three carry the feature in beta, so picking a different one of them does not yield a non-beta version.

**Is the project bound by HIPAA eligibility?**
If so, outcomes do not qualify. Claude Managed Agents is not eligible for HIPAA, and the exclusion covers every sub-feature of the product. Outcomes are one such sub-feature, and dropping them in favor of another part of Managed Agents leaves the answer unchanged.

**Does the project depend on zero data retention (ZDR)?**
The general answer is that outcomes are not eligible for ZDR. A single exception exists: self-hosted Managed Agents under Legacy ZDR. Both parts of that condition belong to it, the self-hosted deployment and the Legacy ZDR arrangement.

**Which API calls do these data handling terms cover?**
They apply to three endpoints:

| Endpoint | ZDR | HIPAA |
| --- | --- | --- |
| `/v1/agents` | Not eligible, apart from the exception above | Not eligible |
| `/v1/sessions` | Not eligible, apart from the exception above | Not eligible |
| `/v1/environments` | Not eligible, apart from the exception above | Not eligible |

A project on one of the three platforms, with neither requirement, can adopt outcomes as a beta feature.